**What a do-it-yourself clearing loop misses**

Walking a Claude API message list, collecting the positions of tool outputs and blanking all but the newest few takes about 15 lines of Python. With `positions` holding the message and block index of every `tool_result`, the core step is:

```python
to_clear = positions[:-keep] if keep > 0 else positions
for mi, bi in to_clear:
    messages[mi]["content"][bi]["content"] = "[cleared to save context]"
```

Such a loop neither counts tokens nor triggers itself. It does not enforce `tool_use`/`tool_result` pairing invariants, cannot exclude particular tools, and gives the model no awareness that anything was cleared. What it implements is a minimal form of tool-result clearing.